**Compaction versus baseline: peak context in the Cookbook demo**

The `compact_20260112` context edit, the Claude API's compaction feature (beta `compact-2026-01-12`), roughly halved peak context in the Claude Cookbook context engineering tutorial published March 20, 2026. A research agent ran the same task twice. With no context management it peaked at 335,279 tokens. With compaction and a trigger of 180,000 input tokens it peaked at 169,164 tokens, and one compaction event occurred. The trigger was set above the roughly 165K tokens of the first batch of file reads, so that run tracked the baseline until the second batch.